# One-sentence requirements, answered with Voyage 4 models

Claude Platform developers who need text embeddings turn to outside vendors, one of which is Voyage AI by MongoDB. Below, four stakeholders at a travel-booking company each state one priority for review search, and each priority maps to a latest-generation Voyage AI text model.

**"Retrieval quality comes first, in many languages."** `voyage-4-large` has the best general-purpose and multilingual retrieval quality. It is the successor to `voyage-3-large`.

**"Give me good results without overspending resources."** `voyage-4` balances quality and efficiency and is optimized for general-purpose and multilingual retrieval. It follows `voyage-3.5`.

**"Keep responses fast and the bill low."** `voyage-4-lite`, whose previous generation is `voyage-3.5-lite`, is optimized for latency and cost.

These three models and their three predecessors have the same specifications: 32,000 tokens of context and a default of 1024 dimensions, with 256, 512 and 2048 as alternatives.

**"We want to run the model ourselves."** `voyage-4-nano` is released with open weights under Apache 2.0 and is downloaded from Hugging Face at `voyageai/voyage-4-nano`. It is not available through the Atlas Embedding and Reranking API. Plan for a default of 2048 dimensions, which differs from the 1024 default of its latest-generation siblings.

**A fifth request: "Our fare-rule notes use airline jargon."** This is a question of domain fit. Models trained on larger or more domain-specific data generally produce better in-domain embeddings. For a unique vocabulary, ask providers about continued training on private data or specialization for a very specific domain, since either can improve performance.